**Which Claude Code subagent hooks need a trusted folder**

Hooks written in the frontmatter of a user-level Claude Code subagent, one kept in `~/.claude/agents/`, run with no extra approval, and so do hooks in definitions supplied through `--agents`. Project-level subagents are treated differently: their frontmatter hooks wait until you have approved the specific folder where the agent file sits. You give that approval by accepting the workspace trust dialog.